Developers planning a bot for Zoom meetings are steered away from the Meeting SDK by the Zoom plugin's AI Companion guide (anthropics/knowledge-work-plugins). Under "Bot restrictions" the guide states: "Meeting SDK does NOT support bots (use RTMS)". The replacement it names needs access approval from Zoom and server infrastructure for WebSocket connections, and it streams transcripts live during a meeting. That replacement is RTMS.